# Design note: tool declarations and the preserved-thinking check

**Problem.** An agent built on the Claude API assembles its `tools` array from live state on each request. On a model with preserved thinking, for example Claude Fable 5.1, the set of tools is part of what each `thinking` block's `signature` records, so the team needs to know which variations are safe.

**Ordering needs no work.** The API's conversation check identifies tools by name and compares them as a set. Sorting the array, or letting its order vary between requests, changes nothing for this check.

**Deferred tools have a window of freedom.** A tool marked `defer_loading` is left out of the comparison for as long as nothing has named it. Three things can name it: a tool result, a tool-search result, or a `tool_addition`. After one of them does, the exemption no longer applies.

**Defaults are tolerated.** The request-diffing script `prefix_diff.py`, which ignores what the API ignores, lists smaller cases in its header. A tool field left at its default is among them, as is a single turn split into several messages. The thinking blocks themselves are also outside its content comparison.

**Dynamic descriptions are edits.** Rendering the date into a description changes the tool, and the script attributes the mismatch to the tool and the first differing character:

```text
tools: lookup_order description changed at char 23: "...order by id." -> "...order by id. Today is 2026-09-02."
```

**Past tool traffic must stay as sent.** The check counts any change to the `tool_use.input` values or tool-result text of earlier turns, and to image bytes.

**Decision.** Keep descriptions static, replay tool calls and results unchanged, and spend no effort on array order.